The `evaluated_at` value in a Compliance API Security posture response marks the moment of the call, which is also when every security control was evaluated. It sits at the top level of the JSON from `GET /v1/compliance/organizations/{organization_id}/security_posture`, as this excerpt shows:

```json
{
  "type": "security_posture",
  "organization_id": "91012d09-e48b-438e-a489-1bebfd8fa6f9",
  "evaluated_at": "2027-02-09T09:00:02.417305Z"
}
```

The timestamp does not promise that very recent edits are included: a change from the last few minutes before it might not show.